**Why a laptop jumped from version 6 to version 18**

Priya keeps the software inventory for a small architecture firm. One morning a laptop that had listed Claude Desktop 6.28899.6 showed 18.19841.1, and a second machine showed 18.19841.0. She suspected a reporting error.

The inventory was correct. Claude Desktop v18.19841.1, released on 2026-12-01, changed how versions are numbered, and the first number moved to 18. That release bundled Claude Code 2.1.334. Some computers got 18.19841.0 first, which came with Claude Code 2.1.332, and the release notes for 18.19841.1 covered that build too.

The first laptop needed extra reading. A computer that updated from 6.28899.6 or earlier also received the changes from 7.37095.0, so Priya had to read the notes for 7.37095.0 alongside those for 18.19841.1.